A crossword-construction app has a slider labeled "reasoning length." Each position maps to a number of tokens, and the code sends that number as `budget_tokens`. The developer now wants Claude Opus 5.6 to decide by itself how long to reason about each clue.

Adaptive thinking does that: for every request, Claude determines whether to think and for how long. The slider can't come along unchanged, because adaptive thinking takes no `budget_tokens`. In the Python SDK, the Messages API request carries only the thinking type:

```python
client = anthropic.Anthropic()

response = client.messages.create(
    model="claude-opus-5-6",
    max_tokens=16000,
    thinking={"type": "adaptive"},
    messages=[{"role": "user", "content": "Write a cryptic clue for ORCHARD."}],
)
```

To move the existing fixed-budget code, the developer follows Anthropic's extended thinking migration guide. The main control afterward is effort, a level from `low` to `max` that changes how often and how deeply Claude thinks.